A rep whose sequence sends fall below a quarter of their own `contactsResearched` is flagged as researching but not sending, and one whose `tasksDisqualified` exceeds half of `tasksMarkedDone` as disqualifying a lot. Falling under half of one's own previous 4-week average counts as a big drop. Page views alongside 0 on every metric is called active but not acting, and 90+ days without an action is dormant, which may mean the rep left the team. These cut-offs are among the 1:1 coaching flags in manager-report, a Common Room plugin skill.